The admin panel for a property-maintenance ticketing tool has a planned screen listing outstanding retry discounts, with a status check and a cancel button beside each. The engineer assigned to it can't find the API calls.

They don't exist. The discounts come from fallback credit, a Claude API beta in which a refusal returns `stop_details.fallback_credit_token` so that a retry on another model avoids caching the conversation at cost twice. No endpoint reads a token or revokes one. Outside message threads the token is stateless: the API keeps no record of it. The panel can show only what the tool logged itself, such as the refusal time, from which the 5-minute lifetime follows. One related trap: token counting rejects the `fallback_credit_token` field, so a retry body must have it removed before being counted.